**When I post a `tool_result`, my loop rebuilds the assistant turn from just the `tool_use` block. Is that fine with progress updates enabled?**

Change it. In a Messages API conversation with progress updates, the assistant message should be Claude's previous response in full, thinking blocks included. A progress update, the short note before a tool call, is itself a thinking block. The text you see is a summary, and returning the block gives Claude its full note on the next request. In Python:

```python
messages.append({"role": "assistant", "content": response.content})
messages.append({
    "role": "user",
    "content": [{
        "type": "tool_result",
        "tool_use_id": tool_use_id,
        "content": "from session import retry  # tokens last 3600s",
    }],
})
```

Keep sending `"display": "updates"` and the `thinking-display-updates-2026-08-18` beta on the follow-up call to a supported model such as `claude-opus-5-5`, because the setting is in beta.